Grace, a real estate agent, can still scroll through old conversations in a tab on her phone, but she can't send anything new there, the alerts have gone quiet, and her second phone won't pair.

These are the effects of Dispatch turning off. Dispatch was a limited beta feature in Claude Cowork and has been retired. Users can't send messages to it or pair a new phone, and Dispatch notifications stop. It no longer appears in Claude Desktop or on the web. In Claude Mobile, the Dispatch tab becomes read-only if there is chat history.

Past chats are readable there only for now, so Grace should save what she wants to keep. For at least 30 days after her notice appeared, Settings > Desktop app in Claude Desktop offers copy or download options, depending on her plan and organization restrictions.